# Decision guide: which Claude Console safeguard limits the cost of a leaked API key?

A leaked Claude API key or a faulty script can drive usage far above what a team expects. The Claude Console control to set up depends on whether the API organization has custom or standard rate limits.

| Organization type | What to configure | Where |
|---|---|---|
| Custom rate limits | Spend limits | Billing page, platform.claude.com/settings/billing |
| Custom rate limits | Workspace rate limits | Rate limits page, platform.claude.com/usage/limits |
| Standard rate limits | Auto-reload | Billing page, platform.claude.com/settings/billing |

**If the organization has custom rate limits**, set both the spend limits and the workspace rate limits. They protect against unexpected usage caused by leaked keys or errant scripts.

**If the organization has standard rate limits**, turn on auto-reload and configure it. Auto-reload defines a threshold at which the card on file is charged automatically to replenish usage credits. Its limits need careful thought because they do two jobs: they keep service continuous, and they serve as a safeguard when a leaked key or a coding mistake produces unusually high usage.

**For either type**, Anthropic recommends close monitoring. Review two Console pages regularly for the organization's API keys: Logs at platform.claude.com/logs and Usage at platform.claude.com/usage.

Those reviews say more when development, testing and production each have their own key, which is advised wherever possible. Separate keys let a team tie usage to a particular internal use case. If one of them is compromised, the team can quickly disable that use case alone and contain the damage.